A senior attorney signs off on review memos drafted for her team. When a memo says nothing about federal sector laws, she cannot tell whether none applied or nobody looked.

The dpa-review skill in Anthropic's claude-for-legal privacy-legal plugin removes that doubt. If a Data Processing Agreement involves a federally regulated data category, such as those under GLBA, HIPAA, FERPA or COPPA, the skill tells Claude to research the currently operative provision and cite it. Any sectoral gaps are flagged in the deal-breakers list, alongside GDPR and state-privacy gaps.

If no federal overlay applies, Claude is told to say so explicitly:

> "no federally-regulated data categories identified; sectoral overlay n/a"

The purpose of that line is to show the reviewing attorney that the check happened, so she is not left wondering whether it was skipped.